Running `/claude-api latency-optimize` in Claude Code gives a developer both a measurement and a set of tests. The measurement shows where the application waits for the Claude API. The tests cover changes intended to make that wait shorter, under the condition that output quality is not lowered. The command is part of the Claude API skill:

```
/claude-api latency-optimize
```